**Q: Anthropic's Prompt Engineering Interactive Tutorial puts hallucinations in its Advanced part, doesn't it?**

It does. The Advanced level of the course opens with Chapter 8, Avoiding Hallucinations. Its only other numbered chapter is Chapter 9, "Building Complex Prompts (Industry Use Cases)," the last of the tutorial's nine. After those two comes the appendix, titled "Beyond Standard Prompting," which the README describes as holding even more advanced methods. The Beginner level covers Chapters 1 through 3 and the Intermediate level covers Chapters 4 through 7. The tutorial, in the GitHub repository anthropics/prompt-eng-interactive-tutorial, was written for models that have been retired and is no longer maintained.